Where agents read on the web and how much they get back are separate choices on a self-hosted Claude Managed Agents server. For the first, the operator picks a single approach. An allowlist confines the web tools to chosen domains and their subdomains through `web_tools.allowed_domains`, while a blocklist shuts out chosen domains through `web_tools.blocked_domains`; the two aren't set together. For the second, a token cap on each page that `web_fetch` hands to the model comes from `web_tools.max_content_tokens`, which is unset unless the operator gives it a value.